# Handoff note: watching CMEK after attaching a key to a live workspace

To the engineer taking the next shift:

This morning we attached a customer-managed encryption key (CMEK) to our production workspace on Claude Platform. The key lives in AWS KMS and wraps the data keys that Anthropic uses to encrypt our stored data. Here is what to keep in mind while you watch it.

**The key may not be in effect yet.** This workspace was already serving requests. On Claude Platform and Claude Platform on AWS, a key attached to a workspace in use can take up to a day to take effect. Whatever gets written during that wait remains under Anthropic's key.

**Older data will not move.** Chats, files, and sessions from before the key takes effect are not re-encrypted, so do not wait for a migration to finish. Our key protects only what is written afterward.

**Use the right record for each question.**

| Question | Where to look |
|---|---|
| Did the CMEK configuration change? | Compliance API Activity Feed |
| What did Anthropic do with our key? | Our cloud's audit log |

Wrap and unwrap operations do not appear in the Activity Feed, so their absence there says nothing about whether the key is in use. The cloud audit log can record every operation Anthropic performs with the key. On clouds where that logging has to be turned on, doing so is a CMEK setup prerequisite.

**Errors in AWS CloudTrail are not always a fault.** Some CloudTrail entries for a CMEK key are expected errors. Check whether an entry is one of those before you page anyone.